# Office JS or openpyxl: Two Ways the dcf-model Skill Writes a Workbook

The `dcf-model` skill in Anthropic's `anthropics/financial-services` repository builds Discounted Cash Flow (DCF) valuation models in Excel. Its instructions to Claude depend on where the work runs.

| | Inside Excel (Office Add-in) | Standalone .xlsx, no live Excel session |
|---|---|---|
| Tool | Office JS directly, not Python/openpyxl | Python with openpyxl |
| Writing a formula | `range.formulas = [["=D19*(1+$B$8)"]]` | `ws["D20"] = "=D19*(1+$B$8)"` |
| Recalculation | No separate step; Excel calculates natively | `python recalc.py model.xlsx 30` before delivery |

Office JS styling goes through `range.format.*`. For the standalone file, errors are fixed until `recalc.py` reports the status "success", and no formula errors such as #REF!, #DIV/0! or #VALUE! may remain.

The principles are the same in both environments. Every projection, margin, discount factor, present value and sensitivity cell must be a live formula so that the model responds to changed assumptions. In Office JS this means setting `.formulas` and never `.values` on derived cells; in openpyxl it rules out `ws["D20"] = calculated_revenue`. Sensitivity tables, typically three tables of 25 cells for 75 in total, are filled by loops in either tool, and each cell recalculates the full DCF. Placeholder text, linear approximations and manual steps are excluded.

Office JS has one pitfall that the skill flags. After `.merge()`, a range still reports its original dimensions, so assigning a 1×1 array to `.values` on a merged 1×8 header throws an `InvalidArgument` error. The working order puts the value in the top-left cell first:

```js
ws.getRange("A7").values = [["MARKET DATA & KEY INPUTS"]];
const hdr = ws.getRange("A7:H7");
hdr.merge();
hdr.format.fill.color = "#1F4E79";
hdr.format.font.bold = true;
hdr.format.font.color = "#FFFFFF";
```